Enterprise Frontier Safeguards (EFS, in beta) on Claude Platform lets a company link its other Claude organizations once it is approved. A company that serves customers from a separate organization applies from that customer-serving organization, then links the internal one after approval. Until approval, the Verification Portal, Anthropic's application site, should not be opened from the internal organization, since doing so can block the link.